**Four services, four languages, one custom transport**

*Our team has C#, Go, PHP and Ruby apps on the Anthropic SDK. I assumed a single recipe for swapping the HTTP client would work for all four. Will it?*

It works for three of them, and each uses its own name. The replacement is set when you create the client:

- C#: `HttpClient`
- Go: `option.WithHTTPClient()`
- PHP: `requestOptions: ['transporter' => $httpClient]`

Ruby is the exception. Replacing the HTTP client this way does not apply to the Ruby SDK. What `Anthropic::Client.new` takes in Ruby is a `proxy` option. Write the recipe for C#, Go and PHP, and give the Ruby app separate instructions based on `proxy`.